**Q: I put `ClientSecret` right beside `ClientID` in the refresh settings of my Managed Agents vault credential, since they always travel together. Is that the right spot in the Go SDK?**

No, the secret sits one level deeper. For an MCP OAuth credential in a Claude Managed Agents vault (the beta API's store for MCP server credentials), `ClientID` is a direct field of `anthropic.BetaManagedAgentsMCPOAuthRefreshParams`. The client secret can be supplied through that struct's `TokenEndpointAuth` union, using the `OfClientSecretPost` variant:

```go
refresh := anthropic.BetaManagedAgentsMCPOAuthRefreshParams{
    TokenEndpoint: "https://slack.com/api/oauth.v2.access",
    ClientID:      "1234567890.0987654321",
    RefreshToken:  "xoxe-1-...",
    TokenEndpointAuth: anthropic.BetaManagedAgentsMCPOAuthRefreshParamsTokenEndpointAuthUnion{
        OfClientSecretPost: &anthropic.BetaManagedAgentsTokenEndpointAuthPostParam{
            ClientSecret: "abc123...",
        },
    },
}
```

`OfClientSecretPost` takes a pointer to `anthropic.BetaManagedAgentsTokenEndpointAuthPostParam`, and `ClientSecret` inside it is a plain string. Assign the finished struct to the credential's `Refresh` field.